Three things could conceivably cross the line between Anthropic and your cloud when you supply an encryption key: your key, your data, or the data keys that encrypt that data. Only the third does. The key never leaves your key management service (KMS) and is not copied at Anthropic, and the KMS never receives the data. That is the boundary in Anthropic's customer-managed encryption keys (CMEK), where your key wraps and unwraps data keys.